**I copied NVIDIA's docker example for the OpenShell gateway and turned on TLS. That file shows every key I need, doesn't it?**

It did not on OpenShell 0.1.2. The openshell-policy project in Anthropic's claude-quickstarts repository found that a TLS gateway using the docker compute driver would start only with three keys in `[openshell.gateway]`: `guest_tls_ca`, `guest_tls_cert` and `guest_tls_key`. OpenShell's docker deployment example, `deploy/docker/gateway.toml`, did not mention any of them, and `config preflight` passed a config that lacked them. The project sets the keys in its own `stack/openshell/gateway.toml`. In its issue list for OpenShell's maintainers, it said it had expected preflight to report the missing keys and the docker example to show them for a TLS gateway.